**Getting a Python setup ready for Claude Managed Agents memory**

Calling memory store methods from Python takes a recent release of the Anthropic Python SDK, so install or upgrade it first:

```
uv add anthropic
# or: pip install -U anthropic
```

You also need Python 3.11 or later, plus an Anthropic API key that has access to the Claude Managed Agents beta, placed in the `ANTHROPIC_API_KEY` environment variable. These are the requirements of "Build agents that remember your users", the Claude Cookbook guide published April 24, 2026, whose notebook asks for the SDK as `anthropic>=0.91.0`.